**Glossary for a Claude Enterprise MCP tunnel**

These terms describe the feature that lets members of a Claude Enterprise organization use a private Model Context Protocol (MCP) server from claude.ai.

**Owner.** A member whose role is Owner or Primary Owner. Once the organization has been given access to MCP tunnels, this person finds **Tunnels** in **Organization settings**.

**Tunnel domain.** The domain that belongs to one tunnel, for example `abc123.tunnel.anthropic.com`.

**Route.** The tunnel stack's entry for one MCP server. It points to the server's internal HTTP or HTTPS URL and has a name that you choose, which becomes a subdomain of the tunnel domain.

**Connector URL.** The route's subdomain followed by the server's path. A route called `docs` for a server whose path is `/mcp` yields `https://docs.abc123.tunnel.anthropic.com/mcp`.

**Install.** A single deployment of the tunnel stack, either in a cluster or on a host. It typically consists of the next three components.

**`tunnel-client`.** The tunnel client, which uses a connect token to open outbound connections to Anthropic.

**`mcp-proxy`.** The proxy, which picks a route by looking at each request's hostname.

**`setup`.** The setup component, which looks after the proxy's server certificate and the certificate authority (CA) that signs it.

**Tunnel credentials.** Four items: the connect token, the setup token, the CA and the server certificate. Tokens and certificates expire, so their expiry dates must be tracked.